Wen has a long cleanup task for Claude Code in her nonprofit's donation app and a morning full of meetings. She wants Claude to carry on without her, yet she is uneasy about it taking some big step that she never requested.

Auto is the permission mode to reach for. Among Claude Code's permission modes, the settings for what Claude runs without asking, Auto is the hands-off one. Claude runs on its own, and a separate classifier model reviews most actions before they execute. That classifier guards intent: it watches for moves that escalate beyond what Wen actually asked for. It does not check whether the code works, so she pairs Auto with a stop hook that runs her tests once Claude finishes. She presses shift-tab until the status bar shows auto.